# Troubleshooting: moving a vault deletion script to Claude Platform on AWS

**Situation.** A curl command for the beta Delete a Vault endpoint was written for `api.anthropic.com` and now has to run on Claude Platform on AWS. Compare it with this AWS form of the request:

```bash
curl https://aws-external-anthropic.$AWS_REGION.api.aws/v1/vaults/$VAULT_ID \
    -X DELETE \
    -H 'anthropic-version: 2026-10-21' \
    -H 'anthropic-beta: managed-agents-2026-04-01' \
    --aws-sigv4 "aws:amz:$AWS_REGION:aws-external-anthropic" \
    --user "$AWS_ACCESS_KEY_ID:$AWS_SECRET_ACCESS_KEY" \
    -H "x-amz-security-token: $AWS_SESSION_TOKEN" \
    -H "anthropic-workspace-id: $ANTHROPIC_AWS_WORKSPACE_ID"
```

**Is the host still the Anthropic one?** On AWS the host is `aws-external-anthropic.$AWS_REGION.api.aws`. The path `/v1/vaults/$VAULT_ID` stays as it was.

**Does the command still send an Anthropic API key?** The AWS request is signed with AWS SigV4 instead. Three options do that work: `--aws-sigv4` holds the region and `aws-external-anthropic`, `--user` joins the access key ID and secret access key with a colon, and the `x-amz-security-token` header carries the session token. `$AWS_REGION` appears twice, once in the host and once in the signing string.

**Were the Anthropic headers dropped?** The endpoint lists `anthropic-version` (string), `anthropic-beta` (array of `AnthropicBeta` values) and `anthropic-workspace-id` (string) as optional headers. The AWS request above sends all three. A command copied from the direct Claude API example has no `anthropic-workspace-id` line, so add it with the value of `$ANTHROPIC_AWS_WORKSPACE_ID`.

**Does the script parse `id` from the response?** That field of the `BetaManagedAgentsDeletedVault` confirmation is deprecated. Read `vault_id`; the two always have the same value.